**Compliance and self-hosting choices that rule out the cloud review**

An organization that has enabled Zero Data Retention, uses customer-managed encryption keys (CMEK), or has applied the HIPAA configuration to Claude Code and Cowork loses access to one of Claude Code's review features. Turning on the **Allow self-hosted environments** setting has a similar effect, since Claude Code refuses to start that review for as long as the setting stays on. The affected feature is ultrareview, the multi-agent cloud review in research preview that `/code-review ultra` launches.